Sales staff at a commercial kitchen supplier upload price lists and brochures to Claude chats and shared projects. To count uploads by document tag, a developer keeps a spreadsheet where each person types in the tag of whatever they uploaded, and it is rarely current.

The company's tags are Microsoft Purview sensitivity labels, known as MIP labels, and Claude's Compliance API already reports them. Its Activity Feed, an event log served at `GET /v1/compliance/activities`, shows the sensitivity labels of files that members upload to a chat or a project. The developer can drop the spreadsheet and read the feed with a Compliance Access Key or Admin API key that has the `read:compliance_activities` scope. File activities do not include file names, and recording starts only when the Compliance API is first enabled for the organization.